With a limit of two fetches per turn, two failed attempts leave Claude no room for a third, even though nothing was retrieved. The Claude Messages API counts failed web fetches toward the tool's `max_uses` number exactly as it counts working ones. If Claude then calls web fetch directly once more, the `web_fetch_tool_result` for that call comes back as an error, and the code to look for is `max_uses_exceeded`. An over-limit call from code execution (dynamic filtering) instead makes that code run end in an error.